**Q: What are the manual steps to get the quickstarts OpenShell demo polling for sessions?**

From the demo's directory in anthropics/claude-quickstarts (`managed-agents/self-hosted-sandboxes/openshell`), the one-time setup begins with two commands:

```sh
ant apply .
cp .env.example .env
```

The first creates the self-hosted environment and the agent. Next, mint a key for that environment in the Console under Environments -> the environment -> Keys, then uncomment `ANTHROPIC_ENVIRONMENT_KEY=` in `.env` and set it to that key.

With setup done, start the sandbox side:

```sh
./start.sh
```

This script builds the image and then polls the environment for Claude Managed Agents sessions. Leave it running.